The on-call dashboard at a logistics company used to show every outgoing call to Claude as a trace. Since the team upgraded the Anthropic Python SDK from 0.x to v1, the calls still succeed, but they no longer appear in the traces, and no error was raised.

The cause is that v1 uses `httpx2` rather than `httpx`. Libraries that observe or stub HTTP traffic by patching `httpx`, such as OpenTelemetry's `HTTPXClientInstrumentor`, Sentry's `httpx` integration, `respx`, `pytest-httpx` and `vcrpy`, can therefore fail silently. One call fixes all of them: `httpx2.alias_httpx()`, which makes `import httpx` resolve to `httpx2` for the whole process. In an application it goes at the top of the entry point:

```python
import httpx2

httpx2.alias_httpx()
```

It must run before anything imports `httpx`, otherwise it raises a `RuntimeError`. It is meant for applications, and a library should never call it on behalf of its users.